It is late in an on-call shift, and Lena, a site reliability engineer, wants to check a credential store used by her company's agents. She has a terminal, an Anthropic API key and the store's ID, and she would rather not write a program for a single lookup.

One curl command against the Claude API's beta Retrieve a Vault endpoint is enough. A vault is where Claude Managed Agents keeps credentials for agents to use during sessions. With `VAULT_ID` and `ANTHROPIC_API_KEY` set in her shell, she runs:

```bash
curl https://api.anthropic.com/v1/vaults/$VAULT_ID \
    -H 'anthropic-version: 2026-10-21' \
    -H 'anthropic-beta: managed-agents-2026-04-01' \
    -H "Authorization: Bearer $ANTHROPIC_API_KEY"
```

The key travels as a bearer token in the `Authorization` header, and the vault's ID is the last part of the URL on `api.anthropic.com`.